A veterinary clinic's office manager complains that the scheduling agent sometimes fails to ping her phone. The contractor who built it on the Claude TypeScript Agent SDK has been guessing at causes from her descriptions.

The `PushNotification` tool returns delivery details, including whether a push or local notification was sent and why delivery was skipped:

```typescript
type PushNotificationOutput = {
  message: string;
  pushSent?: boolean;
  localSent?: boolean;
  disabledReason?: "config_off" | "user_present" | "no_transport";
  sentAt?: string;
};
```

`message` is the only required field. `pushSent` and `localSent` are optional booleans for the two kinds of notification, and `sentAt` is an optional string. When `disabledReason` is present, it gives the reason for the skip as `"config_off"`, `"user_present"` or `"no_transport"`. The contractor can log these fields on every call and match the manager's missed pings against the recorded reason.